**Expanding from the Claude API to a cloud platform**

A product that serves end customers on the Claude API and adds Amazon Bedrock, Microsoft Foundry or Claude Models on Google Cloud (Google managed) needs a place for its user profiles, which attribute requests to those customers. A fresh organization for the new platform is the wrong place, and so is an organization reserved for the company's own usage. Each customer keeps one profile and one ID everywhere when all profiles are created in the Claude API organization already serving those customers.